Tomasz administers Claude Tag for a university department, and his list of Slack channels has grown long. A lecturer messages him: "Can you give Claude more access in this channel?" and pastes only a link to it. Tomasz starts scrolling through workspaces, looking for the right row.

The search field on the **Channels** tab at `claude.ai/admin-settings/claude-tag` saves him the scrolling. He can paste the channel link copied from Slack straight into it. The same field matches channel names and channel IDs, which helps when a row displays only a raw ID. If Tomasz wants to review everything in one workspace, searching that workspace's name shows its channels.

Once the channel turns up, he opens its page and can add a bundle of access with **Add > Bundle** under **Claude's access**.